`$event->content` on an `agent.message` event is an array of content blocks in the Claude PHP SDK's Managed Agents event stream. Each block has a `type`. To print the agent's words, PHP code walks the array and outputs `$block->text` only for blocks whose type is `text`, doing nothing for any other block. Here `$stream` comes from `$client->beta->sessions->events->streamStream()`:

```php
foreach ($stream as $event) {
    match ($event->type) {
        'agent.message' => array_walk(
            $event->content,
            static fn($block) => $block->type === 'text' ? print($block->text) : null,
        ),
        default => null,
    };
}
```